**I'm new to the Claude API and have a batch I don't want around anymore. What call removes it?**

The call you want is Delete a Message Batch. A Message Batch is the Claude API's name for a group of Message creation requests sent together. To delete one, send a request with the HTTP method DELETE and put its ID in the path:

```
DELETE /v1/messages/batches/{message_batch_id}
```

The same path with `GET` retrieves the batch, so the method is what makes this a deletion. Canceling a batch before its processing ends is a different operation, done with `POST /v1/messages/batches/{message_batch_id}/cancel`.